**Q: I commented `@claude review always` on a PR last week and no longer want a review on each push. How do I unsubscribe, and will it kill the review that's running?**

Post this as a top-level comment on the GitHub pull request:

```text
@claude review stop
```

It ends the pull request's subscription to push-triggered Code Review reviews. It doesn't start a review, and it doesn't cancel one that's already running. Claude replies with a comment instead of a check run. `@claude review off` and `@claude review pause` do the same thing.

The command is for pull requests subscribed with `@claude review always` in a repository set to **Manual** or **Once after PR creation**. In a repository set to **After every push**, pushes keep starting reviews after you comment it.